**Spending just one of four breakpoints on tool definitions in Claude**

A Claude Messages API request has four cache breakpoints to distribute, and the whole `tools` array needs only one. Marking the last entry caches that tool and all tools defined ahead of it, so earlier entries stay unmarked. When the array lists `search_documents` first and `get_document` second, the final entry looks like this in JSON:

```json
{
  "name": "get_document",
  "description": "Retrieve a specific document by ID",
  "input_schema": {
    "type": "object",
    "properties": {
      "doc_id": { "type": "string", "description": "Document ID" }
    },
    "required": ["doc_id"]
  },
  "cache_control": { "type": "ephemeral" }
}
```

The added field is `cache_control`, the prompt caching breakpoint, written at the same level as `input_schema`.